I'm new to this. Our partner's product supports linked billing with Claude, so what steps do I follow, and can anyone on my team do it?

Linked billing, currently in beta, has Anthropic bill your Claude Platform organization directly for the Claude usage in a partner's product. Setup begins in the partner's product, where you choose to link your Claude organization. You then sign in to Claude, set a monthly spend limit if you want one, and approve the link. The limit is optional. Not everyone can finish the process, because approval requires the Admin or Billing role. That member approves the link once for the whole organization.